**Which comes first when recording a streamed tool turn?**

The assistant's message is recorded before anything else, and the stop reason is examined before any tool result is requested. This ordering applies to Python code that mirrors the conversation of the Claude API's beta tool runner with `stream=True`. The message comes from `stream.get_final_message()`. For `tool_use` or `pause_turn` alone, the matching `tool_result` user turn comes from `runner.generate_tool_call_response()`; a paused turn has none, so a `None` value is left out.

```python
message = stream.get_final_message()
history.append({"role": "assistant", "content": message.content})
if message.stop_reason in ("tool_use", "pause_turn"):
    reply = runner.generate_tool_call_response()
    if reply is not None:
        history.append(reply)
```